**Should an expensive agent be made cheaper before it works?**

Suppose a team has an agent on the Claude API that costs too much per task and also gets the task wrong. The order of work is to fix correctness first and ignore unit economics for the moment. An agent that fails to solve its problem cannot be turned into a cost-optimal one. This advice opens the checklist in "Cost Optimization on the Claude API", a Claude Cookbook guide from August 9, 2026, where getting the agent working precedes every cost lever.